An application may fail because Claude passes invalid inputs to one of its tools. Adding a response schema through `output_config.format` (JSON outputs) will not fix this on the Claude API, since that schema covers Claude's direct output and leaves tool calls outside its scope. The fix is to set `strict: true` on the tools. This setting is called strict tool use, and it provides guaranteed schema validation for tool names and the inputs sent to them.